**A secret that points at a host the agent may not reach**

Tomás administers agents for a logistics firm on Claude Managed Agents (beta, Claude API). He stored a carrier's API key as an `environment_variable` credential in a vault, the container that holds credentials, and a session then reported a problem with it. His first guess was an expired key.

Listing the session's events with `GET /v1/sessions/{session_id}/events` shows a `session.error` event whose `error.type` is `credential_host_unreachable_error`. This type signals a mismatch between two settings: the credential's `auth.networking.allowed_hosts` includes a host that the environment's network policy does not permit.

The error names what to inspect. `credential_id` is the ID of the affected credential, and `vault_id` is the ID of the vault containing it. It also carries `message`, a readable description, and `retry_status`, which says what the client should do next. Tomás compares that credential's allowed hosts against the environment's network policy.